**Q: In my Claude Code SDK session I hold off on sending priority "now" messages while Claude is fetching a page, since that kills the fetch. Do I still need to time it that carefully?**

Not for web fetches or web searches. Claude Code 2.1.287 (October 1, 2026) improved SDK sessions so that a message sent with priority "now" no longer cancels a running web fetch or web search. The fetch or search keeps loading in the background instead. The improvement named those two operations specifically. Before relying on it, confirm that you are on version 2.1.287 or later; `claude --version` reports the installed version.